**Four wrong inferences about async tools in Claude Managed Agents, and where each goes astray**

Async tools are a beta feature that lets a Claude Managed Agents session keep the agent working and replying while tool calls run. Each inference below sounds reasonable and ends in a mistake.

**1. "A separate feature needs a separate header."** The list of required beta headers has one entry, `managed-agents-2026-04-01`. There is no async-specific header to look for.

**2. "Zero data retention is 'Not eligible', so no setup qualifies."** This overlooks an exception. Async tools are eligible for zero data retention (ZDR) in exactly one case: self-hosted Managed Agents under Legacy ZDR. All other setups are not eligible.

**3. "If self-hosting opens an exception for ZDR, it opens one for HIPAA too."** The two statuses are stated separately. The Legacy ZDR exception is about ZDR and nothing else, and none is listed for HIPAA. The "Not eligible" HIPAA status applies to all Managed Agents sub-features, async tools included, so a workload that requires HIPAA eligibility can't depend on them.

**4. "All three platforms are in beta, so their model lists must match."** The status is the same, but the lists are not. Claude Mythos 5.2, Claude Mythos 5.1 and Claude Mythos 5 are listed for the Claude API and for Claude Models on Google Cloud (Anthropic managed), and they are absent from Claude Platform on AWS. The opposite conclusion, that the lists differ in many places, is also wrong. Those three Mythos models are the whole difference.